`ANTHROPIC_LOG` is the environment variable that switches on logging in the Anthropic Python SDK, the `anthropic` package used to call the Claude API. Set it as `ANTHROPIC_LOG=debug` or as `ANTHROPIC_LOG=info`; either value enables the SDK's logs. The output is emitted through `logging`, the module in Python's standard library.